A custom Skill is something a user can ask Claude to create after working on company newsletters for a while. Claude Academy recommends tuning preferences over time: as the user discovers how they like the content formatted and which channels work best for sourcing information, they give Claude that feedback and then ask it to create a Skill.